**Q: I rewrote the instructions in one of our managed projects, and some people got the update while others didn't. Also, will deleting the entry pull it from their machines?**

The uneven update is expected. In Claude Desktop on third-party platforms (3P) 20.10192.0 or later, each user holds a personal copy of a project listed in `managedProjects`. When you change an entry, the change reaches only the copies whose name, description, and instructions the user hasn't changed. Someone who edited their copy's description, for example, doesn't receive your new instructions.

Deleting the entry won't take the project away. When you remove an entry from `managedProjects`, users keep their copy. An entry with a new `id` makes a new project for everyone.